Prior-art, freedom-to-operate, patent-landscape, evidence-of-use and SEP-essentiality research each have a similarly named tool in one Claude plugin: `prior_art_search`, `freedom_to_operate`, `landscape`, `evidence_of_use` and `sep_analysis`. The same tool list holds `landscape_status`, `examiner_compare`, `filewrapper_search` and a tool named simply `search`. The plugin offering them is IP Author, found in the Claude marketplace, where it is described as patent search and analysis.